**The coding tool behind Anthropic's agent loops**

Deep research, video creation and note-taking are not programming tasks, yet Anthropic said on September 29, 2025 that it had been doing all three with a tool first made to help its own developers be productive. The company added that this tool had begun to power almost all of Anthropic's major agent loops. The product in question was Claude Code, Anthropic's agentic coding solution.